`config: {type: self_hosted}` makes a Claude Managed Agents sandbox self-hosted.

```
config: {type: self_hosted}
```

The setup around it involves `ANTHROPIC_ENVIRONMENT_KEY`, `EnvironmentWorker.run` and `EnvironmentWorker.handle_item`, `environments.work.poller(drain)`, and `beta_agent_toolset`. Choosing this type has a security consequence: hardening, egress, key custody and trust boundaries are owned by the customer, and there are things that Anthropic cannot do for such a sandbox.